A revenue team with a week's worth of signed contracts does not need to hand them to Claude Cowork individually. One request can yield a revenue recognition intake sheet spanning all of them, since Claude handles the full set in one pass. The way to get this batch behavior is to word the ASC 606 extraction prompt so that it asks for fields from every executed contract.